# Decision guide: which error counter to read on a Claude Code self-hosted runner

The runner executes Claude Code cloud sessions on your hosts in a self-hosted environment, a public beta for Team and Enterprise plans. Its Prometheus endpoint has several error counters, and the right one depends on where the failure happened.

**A poll failed.** Read `claude_code_self_hosted_runner_poll_errors_total{error_kind}`, the running total of PollWork failures. The kinds are `transport`, `timeout`, `5xx`, `429`, and `4xx`, and all five series are there as soon as the process starts. Alert on `rate(...[5m]) > 0`, and also when `claude_code_self_hosted_runner_last_poll_age_seconds`, the seconds since a poll last succeeded, exceeds 60.

**A session failed before reaching init.** Read `claude_code_self_hosted_runner_session_init_errors_total`. It covers a checkout hook failure, git prep, a token issue, and a crash of the session's child process before init.

**A `SessionStart` hook reported an error outcome.** Read `claude_code_self_hosted_runner_session_start_hook_errors_total`. It increases by one for every failing hook execution, so it counts executions and not sessions.

**A turn ended on an API error.** Read `claude_code_self_hosted_runner_turn_api_errors_total{error_kind}`, available in Claude Code v2.1.341 or later. Kinds include `claude_code_version_too_old`, `tls_untrusted_ca`, `429`, and `5xx`. The values `429` and `5xx` also occur in the poll counter, so check the series name to tell a failed turn from a failed poll.

**A `PreToolUse` hook failed without deciding a tool call.** Read `claude_code_self_hosted_runner_hook_no_verdict_total{tier,reason,call_refused}`, which needs v2.1.345 or later on both the runner and the child. `reason` holds values such as `timed_out`, `tier` is `managed` for hooks from managed settings, and `call_refused` is `true` when the failure blocked the call.